**Q: I'm debugging a language server that my Claude Code plugin launches, and every time it crashes it comes right back. How do I make it stay down, or at least limit the retries?**

Two optional fields in the server's `lspServers` config control this. `restartOnCrash` defaults to `true`, which is why the server returns. Set it to `false` to leave a crashed server stopped. The same field also decides whether the server restarts after a startup timeout, which happens when it exceeds the `startupTimeout` you set for answering the initialize request.

```json
{
  "lspServers": {
    "go": {
      "command": "gopls",
      "args": ["serve"],
      "extensionToLanguage": { ".go": "go" },
      "restartOnCrash": false
    }
  }
}
```

To cap the retries instead, use `maxRestarts`. It sets the number of restart attempts before Claude Code gives up and accepts zero or more.